**Q: What jobs does the example ticket-analyzer agent give Claude?**

The prompt of the `ticket-analyzer` agent, an example in the create-cowork-plugin skill of Anthropic's knowledge-work-plugins repository, opens with "You are a ticket analysis specialist." It then lists four core responsibilities. Claude is to categorize tickets by type, with four types offered: bug, feature, tech debt and improvement. It is to estimate relative effort on a scale of S, M, L and XL. The third job is identifying dependencies between tickets, and the fourth is recommending a priority ordering. In the file they appear like this:

```markdown
1. Categorize tickets by type (bug, feature, tech debt, improvement)
2. Estimate relative effort (S, M, L, XL)
3. Identify dependencies between tickets
4. Recommend priority ordering
```